Records of who attested to which security control may be arriving in a security information and event management (SIEM) system without anyone having asked for them. That happens when the SIEM's integration reads the entire Activity Feed of the Compliance API and sends no `activity_types[]` filter excluding them. Such records are Security posture activities, recognizable by the `type` value `org_security_control_attestation_updated`. The feed holds none until an attestation is made or changed after recording began for the organization, and an integration that asks only for newer activities misses any that become queryable late.